Console access on a self-hosted Claude Managed Agents server works in two stages. Loading the console, which is a webpage, takes no credential from anyone able to reach it. Performing any action in it requires the person to sign in through your identity provider. The server serves the console by default at the address and port that it uses for API requests, and you can turn the console off to stop serving it.